**Q: How does the initiating-coverage skill check its charts before moving on?**

A: Step 6 (Quality Check) of Task 4 runs a Python function called `verify_charts()`. The skill is in the equity-research plugin of Anthropic's financial-services repository, and the function performs three checks.

First, it confirms that the four mandatory PNG files exist: `chart_03_revenue_by_product_stacked_area.png`, `chart_04_revenue_by_geography_stacked_bar.png`, `chart_28_dcf_sensitivity_heatmap.png` and `chart_32_valuation_football_field.png`.

Second, it counts the files in the current directory that start with `chart_` and end in `.png`, and compares the total with a target of 25–35:

```python
chart_files = [f for f in os.listdir('.') if f.startswith('chart_') and f.endswith('.png')]
```

Third, it runs a file-size check on a sample of those files, looking for charts that may be low resolution.